An accreditation ID is asked of both kinds of university, and both may leave out the registration number, when they apply to Anthropic from a vendor's link for zero data retention or the beta Enterprise Frontier Safeguards. The difference lies in the remaining items. Only the public institution provides a government web page naming it, and only it may also omit the majority owner and finance figure. These rules separate the public university and private university types in the Verification Portal for Claude customers.